**What must be in place before claude.ai can search Slack**

Two conditions have to be met before Claude in claude.ai can look through Slack content. First, the organization needs a Team or Enterprise plan. Second, a Slack admin must have added the Claude app in Slack to the workspace, and that installation comes ahead of any enabling step in claude.ai. Once both are true, the organization can turn on the Slack connector, the feature that gives Claude search over channels, direct messages, and files.